**I assumed our Legacy ZDR terms set the retention rules for everything at Anthropic, including what the Compliance API returns. Then I saw a multi-year figure for the Activity Feed. What gives?**

The assumption is the problem. Data you can reach through Anthropic's Compliance API has a retention model of its own, which sits outside both the legacy zero data retention (Legacy ZDR) arrangement and the HIPAA readiness arrangement. The Activity Feed is one example: it retains data for 6 years.

Don't apply that number to all Compliance API data, though. Other kinds have different rules; claude.ai chat, file, and project content, for instance, follows your organization's retention policy unless a user deletes it sooner.